`client.messages.stream()` in the Anthropic Python SDK opens a streamed Claude API response inside a `with` block. For extended thinking on Claude Sonnet 5.5, where Claude reasons before answering, it takes adaptive thinking and an effort level. Iterating over the stream yields events, and the code branches on `event.type`. The Claude Cookbook's extended thinking example handles four types: `content_block_start`, `content_block_delta`, `content_block_stop` and `message_stop`.

```python
import anthropic

client = anthropic.Anthropic()

with client.messages.stream(
    model="claude-sonnet-5-5",
    max_tokens=16000,
    thinking={"type": "adaptive", "display": "summarized"},
    output_config={"effort": "xhigh"},
    messages=[{"role": "user", "content": "List every valid ordering of the five talks."}],
) as stream:
    for event in stream:
        print(event.type)
```